**Our CI job runs `claude plugin eval` with `--json` and dies with "is not a trusted plugin directory, and this run cannot stop to ask you about it". How do we get past that?**

Claude Code shows this error on the first run against a directory it doesn't trust yet, when it has no way to prompt you. That happens if stdin or stdout isn't a terminal, or if you passed `--json`.

One fix is to run the command once in a terminal and answer the prompt:

```bash
claude plugin eval <dir>
```

The other is to add `--trust-plugin` to the command:

```bash
claude plugin eval <dir> --json --trust-plugin
```

Pass that flag only if you trust both the plugin's code and its eval suite.